# Decision Guide: Polling or Webhooks for a Zoom Scribe Batch Job

The scribe skill of the Zoom plugin for Claude describes a Zoom Scribe batch job in five steps, and only one of them contains a choice. The job is submitted and a `job_id` is received. The caller then either polls `/jobs` or waits for a webhook. Afterward it inspects `/jobs/{jobId}/files` and ingests the transcript outputs.

**If you poll,** the step consists of checking `/jobs`, after which the flow moves on to the job's files.

**If you wait for a webhook,** the plugin's example pairs that route with a verification pattern, the JavaScript function `verifyZoomWebhook(rawBody, timestamp, signature, secret)`. Its body, which relies on `import crypto from 'crypto';`, has three lines:

```js
const message = `v0:${timestamp}:${rawBody}`;
const expected = `sha256=${crypto.createHmac('sha256', secret).update(message).digest('hex')}`;
return crypto.timingSafeEqual(Buffer.from(signature), Buffer.from(expected));
```

A handler built on this pattern depends on three details:

- The signed message is built from the raw request body, preceded by `v0`, a colon, the timestamp and another colon.
- The expected signature is not the bare digest. It is `sha256=` followed by the hex digest of an HMAC-SHA256, a hash keyed with the secret.
- The received and expected signatures are compared as buffers through `crypto.timingSafeEqual`, and the result of that call is the function's return value.

**In both cases,** the pipeline ends with the same two steps, inspecting `/jobs/{jobId}/files` and ingesting the transcript outputs.